The cloud KMS (key management service) audit log of an organization that uses customer-managed encryption keys (CMEK) records Anthropic's use of the organization's key. The log is CloudTrail, Cloud Audit Logs, or Azure Monitor. It is not a per-read record. Keys are cached for short periods during operation, so an individual human read by Anthropic personnel does not necessarily produce a distinct KMS decryption entry, even when Access Transparency records that view.